**How long to hold PHI back from cloud features**

One hour is the minimum wait after the Primary Owner of a Claude Enterprise organization applies the unified HIPAA configuration, and waiting alone isn't enough. An Owner must also have switched on the cloud feature in question, for example Remote Control or Claude Code cloud sessions. These two conditions form the cloud features check, one of several checks that confirm the configuration. Protected health information (PHI) belongs in a newly covered feature only after all applicable checks pass.